**The "Escalation Check" in `/legal-response` output**

"Escalation Check" is a heading in every response formatted by the `/legal-response` skill of Anthropic's Legal Productivity Plugin. It reports on escalation triggers, which are characteristics of a situation that should not receive a templated reply, such as an inquiry from a regulator, government agency or law enforcement. The heading is followed by one of two things: a confirmation that no triggers were detected, or the flagged triggers with recommendations.

```
### Escalation Check
[Confirmation that no escalation triggers were detected, OR flagged triggers with recommendations]
```